**Choosing an effort level for a coding assistant**

A team building a coding tool on Claude Sonnet 5 wants strong output and efficient token use at the same time, and must decide how to set effort, the parameter that balances intelligence against tokens spent. Autonomous features and fewer required user interactions belong to the same recommendation. For the effort value itself, the advice is `xhigh` or `high`.